**Troubleshooting: a Managed Agents memory store call returns a 400 error**

*Symptom.* An application built on Claude Managed Agents sets its beta headers explicitly. A request to a memory store endpoint, for example `GET /v1/memory_stores/{memory_store_id}/memories`, fails with status 400. Memory stores are the beta feature that keeps agent memory across sessions.

*Likely cause.* The request carries two beta headers at once, `managed-agents-2026-04-01` and `agent-memory-2026-07-22`. That pair is rejected with a 400 error on memory store calls on the Claude API, on Claude Platform on AWS, and on Claude Models on Google Cloud (Anthropic managed). Code can end up in this state when it already sends the Managed Agents header everywhere and a developer appends the memory header to it.

*Fix on those three platforms.* Replace the header rather than adding a second one. A memory store call should send `agent-memory-2026-07-22` and omit `managed-agents-2026-04-01`. Session endpoints are a different matter: they use `managed-agents-2026-04-01`, and that includes attaching a memory store to a session. An application that sets headers by hand therefore chooses the header according to the endpoint it is calling.

*If the application runs on Amazon Bedrock.* The correct header is the other one. Bedrock's memory store requests take `managed-agents-2026-04-01`, so remove `agent-memory-2026-07-22` from them. Bedrock differs in a second way that matters during debugging: the agent gets to a store through memory tools run by the service, and no directory for the store is mounted in the sandbox. AWS's documentation covers that setup.